When a PowerPoint deck has drifted from an organization's brand guidelines, with the wrong typefaces or colors on some slides, Claude can both find the problems and repair them. Checking the deck against the guidelines and fixing off-brand fonts and colors is one of the capabilities of auxi, a plugin listed in the Claude marketplace that acts on the open presentation.